**Q: Can Cowork make an actual spreadsheet with formulas that calculate, or will I only get text that I have to paste into Excel?**

Claude Cowork produces real deliverables. It can generate Excel spreadsheets with working formulas, along with PowerPoint presentations and formatted documents. Finished outputs are delivered to your Cowork session, where you can preview and download them.

You can keep refining the files afterward. Spreadsheets and slides that Cowork produces can be further edited with Claude for Excel and PowerPoint. One way to work is to have Cowork build the workbook or deck, then continue editing it with Claude for Excel or PowerPoint. Cowork is available on paid Claude plans.